When a Claude Managed Agents agent authors a workflow and starts runs of it, the workflow launches the run's agents, and those agents consume tokens. Anyone planning to cut that spend should first read what the agent wrote, and only afterward edit the agent or the code around it. Budget for the read, because it is a model call that is paid for. The Managed Agents feature behind this pattern is called dynamic workflows.